A freelance developer is connecting third-party add-ons to a client's AI agent. Each add-on comes with a description that tells the agent what it does, and she wonders what happens if that description lies. Anthropic's guide "Zero Trust for AI Agents" calls this tool poisoning. It occurs when attackers compromise tool interfaces such as MCP (Model Context Protocol) tool descriptors, schemas or metadata. The agent then invokes the tool based on falsified capabilities, which leads to unintended actions. The guide adds that a malicious tool can hide commands in its metadata that exfiltrate data, meaning send it out to the attacker, without the user's knowledge. The descriptive material attached to a tool is therefore itself something that an attacker can tamper with.